Priya runs the back office of a furniture retailer and has built a support agent with the Claude Agent SDK. Customers keep asking where their orders are. The answers live in the company's order database, which the agent cannot see, so Priya pastes query results into prompts by hand.

Custom tools in the Claude Agent SDK remove that step. A custom tool is a function that Priya defines and that Claude can call during a conversation. The SDK exposes these functions through its in-process MCP server, a server that runs inside her application. She can write one function that looks up an order in the database and another that calls the shipping company's API, then let Claude call them when a customer asks. The same mechanism covers domain-specific logic, such as her delivery-window rules, or any other capability her application needs.